**`.mcp.json` in an `org-plugins/` plugin**

`.mcp.json` is the file in which a plugin lists its MCP (Model Context Protocol) servers by name. It sits in the plugin's folder inside `org-plugins/`, the system-wide organization plugins directory of Claude Desktop on 3P. Each server is an entry under the `mcpServers` key, as in this remote server named `internal-search`:

```json
{
  "mcpServers": {
    "internal-search": { "type": "http", "url": "https://mcp.example.corp", "oauth": true }
  }
}
```